`## Side` is the heading in the litigation-legal plugin's practice profile, the CLAUDE.md file produced at setup, where the cold-start-interview skill (GitHub repository anthropics/claude-for-legal) records whom the user mostly represents. The allowed forms are:

```
plaintiff | defense | both [default plaintiff/defense] | varies
```

A user who answers "both" is asked to name a default, plaintiff or defense. The answer "varies" means there is no strong default and every matter gets asked.